**The material for a competitor comparison is scattered across three tools**

Kwame leads competitive intelligence at a cybersecurity vendor. His messaging documents are in Google Drive, sales reps post competitor questions in Slack, and notes on lost deals sit in HubSpot. He has been pasting excerpts from each into a chat window.

Connectors let Claude Cowork work directly with those systems. Kwame adds one connector for each tool that he wants Claude to use, and he controls the permissions and access.

- **Google Drive** supplies the positioning doc, the messaging framework and the last comparison deck, so that the new deck matches.
- **Slack** reaches the #competitive channel, where the question came in and where the answer goes back.
- **HubSpot** is optional. It adds win/loss notes and deal context, so that the comparison reflects what actually closes.

Kwame could leave HubSpot out, but he connects it because his deal notes live there.